**What Shift + Tab and "plan mode on" mean in Claude Code**

The words "plan mode on" in the Claude Code status bar are the signal to look for when switching Claude into exploring and planning. A user reaches that state by pressing Shift + Tab, repeating the key combination until the status bar displays those words. At that point Claude Code is in plan mode, where Claude gathers information for a plan and is unable to edit files.